**Tool results by role or by content type**

A tool result can be marked with a dedicated message role or with a typed content part. SEP-1577, a Model Context Protocol (MCP) proposal created 2025-09-30 and preserved as a Final historical record, attributed the role approach to OpenAI: a `"tool"` role (beside `"system"`, `"user"` and `"assistant"`) with a `tool_call_id`, answering `tool_calls` nested in an assistant message. The content-part approach, with `tool_result` parts in `"user"` messages, `tool_use` parts in `"assistant"` messages and no further roles, is the Claude API's.

```json
{
  "role": "assistant",
  "content": [
    { "type": "text", "text": "Let me use a tool..." },
    { "type": "tool_use", "id": "call_1", "name": "get_weather", "input": {"location": "London"} }
  ]
}
```